Priya runs product for a small travel-booking app. She spends most of her day working with Claude, and each time she wants to hear from real customers about a new checkout flow, she has to stop, switch to another system and set things up there. She wonders whether that work can happen where she already is.

The UserTesting plugin, listed in the Claude marketplace, addresses this. It connects UserTesting to an AI workflow so that a user can build and launch tests and access customer insights without leaving their tools. The listing's tagline is "Real customer insight in your AI workflow." To get started, Priya would open the UserTesting page at claude.com/marketplace/plugins/usertesting and use the "Add to Claude" link, which opens in a new tab.